**Masking structured values, JWTs, and AWS credentials in the Claude Code sandbox**

Three kinds of credential got dedicated masking support in the Claude Code sandbox with release 2.1.224 (August 7, 2026). Two conditions apply to all three: `network.tlsTerminate` is required, and the options count only in user, managed, or `--settings` settings.

- To re-sign AWS SigV4 requests, use `awsPairs`/`sigv4`.
- For masking that understands JWTs, combine `decode: "jwt"` with `maskClaims`.
- For env values that hold structured data, the options are `extract` and `onExtractNoMatch`.